**I'm new to security tooling and keep seeing acronyms. What kinds of analysis can Claude actually use once the Semgrep plugin is in Claude Code?**

The Semgrep plugin connects to Semgrep's MCP server, which is the connection that gives Claude access to Semgrep's full analysis capabilities. Three of them are named in the plugin's marketplace listing. The first is SAST, which stands for static application security testing. The second is SCA, short for software composition analysis. The third is secrets detection; hardcoded secrets are among the issues the plugin scans for. The listing introduces these three with the word "including", so they are presented as part of what the MCP server connection offers Claude.